So that a reviewing attorney can tell the search for earlier work was actually done, Anthropic's claude-for-legal privacy-legal plugin has Claude report an empty result openly. If the outputs folder holds neither a triage nor a Privacy Impact Assessment on the activity, Claude is instructed to say so and to label the work a cold start, meaning there is nothing to reconcile. The `pia-generation` skill contains this instruction.